A journalism student, Aiko, keeps running into gray areas. Is it fine to have AI suggest interview questions? What about tightening her lede? No rule she has been given covers each case, and she is tired of agonizing over every one.

Claude Academy's AI Fluency for Students course speaks to this in Lesson 5, "Being the human in the loop." One of its key takeaways is that a personal commitment to responsible AI use helps a person navigate ethical complexities. With her own commitment worked out ahead of time, Aiko has something to consult when an unfamiliar case appears.

The lesson guides learners toward that commitment through a personal AI collaboration policy, meaning guidelines that reflect their own values. Aiko can write hers in the lesson's exercise and check new dilemmas against it.